**The objective of an eval-driven cost search**

An eval-driven cost search changes a Claude-powered app's prompt, model or effort setting round by round and scores each candidate on an eval. The process that proposes the changes, called the optimizer, pursues exactly the objective written down for it. If that objective is quality alone, nothing restrains spending: one measured quality-only climb raised cost per deliverable by 75%. Cost is optimized only when it is registered in the objective.

For a team that wants lower cost subject to quality, the objective takes the form of three adoption gates, all of which a candidate must pass:

1. Its held-out score stays within a named band of the incumbent, the configuration it would replace.
2. It is strictly cheaper, by more than a registered margin.
3. The mechanism predicted for the saving is visible in the measurements.

These gates are the objective itself, so they belong in the plan sign-off.

Two of the gates rest on definitions that have to be settled in advance. "Cheaper" needs a pricing basis: which price sheet applies, whether accounting is cache-adjusted or flat, and whether prices are promotional or standard. A single run's reported cost can differ severalfold across bases, so the basis is locked and stated at the start.

"Held-out" needs equal care. Any split whose score picks each round's winner is a selection set, even when it carries the label "test". The headline number comes from confirm runs that were registered beforehand, and the team should expect the gain to shrink between the training data and the holdout.